# Timeline: what the Compliance API Activity Feed shows after a retention policy edit

Follow an illustrative week in an organization whose admin shortens the data retention policy.

**Monday: the admin saves the new policy.** The feed gains a `claude_organization_settings_updated` activity containing a `data_retention_periods` update. That activity type records setting changes that someone saves.

**Tuesday: the policy removes a chat, a project, and a published artifact.** Nothing is recorded for them. Retention-driven deletions produce no `claude_chat_deleted`, `claude_project_deleted`, or `claude_published_artifact_deleted` entry, so the absence of a `*_deleted` activity says nothing about whether the content survives.

**Wednesday: a user deletes a scheduled task, and its sessions are deleted as a result.** Those sessions get no `ccr_session_deleted` activity.

**Thursday: Anthropic changes the default of a setting.** The feed stays silent here too. The Get effective organization settings endpoint returns the current value.

**Friday: a late entry turns up.** The chat that the policy removed on Tuesday belonged to a session in the cloud. Its `ccr_session_deleted` activity can take hours or days to arrive, whether the retention policy or the Compliance API deleted the chat. The entry's `created_at` is the time of the deletion, which can fall in a window you have already read, so query the older window again:

```bash
curl --fail-with-body -sS -G \
  "https://api.anthropic.com/v1/compliance/activities" \
  --data-urlencode "activity_types[]=ccr_session_deleted" \
  --data-urlencode "created_at.gte=2026-04-01T00:00:00Z" \
  -H "x-api-key: $ANTHROPIC_COMPLIANCE_ACCESS_KEY" \
  -H "anthropic-version: 2026-10-21"
```

Repeated queries return entries you already hold, so deduplicate them on `id`.